**I'd like small examples of Claude platform features that I can run on my laptop against the ordinary Messages API. Does the Code with Claude material have anything like that?**

*Building Blocks*, in `building-blocks/` of anthropics/cwc-workshops, fits that description. It consists of six short Python programs written against the plain Messages API, one for each Claude developer platform feature:

- code execution with the Files API
- programmatic tool calling
- tool search
- the advisor tool
- effort
- the memory tool with context editing

Every file has one line for you to change before running it again, so you can follow along on a laptop.